Priya runs a small team that writes software for a regional library network. She wants to build an application on a language model, but it needs to work with the libraries' own catalogue notes and reading guides. A colleague asks her what kind of tool is meant for feeding a model that extra material.

LlamaIndex is one answer. It is a data framework for LLM-based applications that benefit from context augmentation, meaning applications that do better when the large language model (LLM) is given added context. Priya's project fits that description, since the library material is the context she wants to add. The code for LlamaIndex lives on GitHub in the repository run-llama/llama_index, at https://github.com/run-llama/llama_index. Anthropic's Claude Cookbooks repository, anthropics/claude-cookbooks, also has cookbooks for building LLM applications using Anthropic and LlamaIndex.